**Q: I've been hand-grading my chatbot's eval outputs every time I tweak the prompt. With a few hundred questions, it's eating my week. Is there a better way?**

Have Claude do the grading. The Claude Cookbook recipe "Building evals" (published March 3, 2024) calls this model-based grading: Claude reads each output, compares it with a description of a correct answer, and labels it in place of a human grader.

The recipe offers it for your situation. Manual grading gets tedious quickly, especially at realistic eval sizes of dozens, hundreds or thousands of questions. Grading is also a cost you pay on every re-run, while writing the questions is typically a one-time cost. Before relying on a Claude grader, try it on your task and read some samples, since that is the only way to learn whether it grades your task well.